Comparing cloud commitment offers for a given SKU and quantity is something a user can do from within Claude. The same user can search the catalog of purchasable SKUs and look through their own live resource inventory. All three abilities belong to the Archera connector, which ties Claude to commitment portfolios across AWS, Azure and Google Cloud.